**What happens to a possible cause that nothing in the records backs up? Does the Claude for Manufacturing breakdown-diagnosis skill drop it?**

It stays in, with a label. Under the citation rule of the breakdown-diagnosis skill in Anthropic's Claude for Manufacturing plugin, "A candidate with no citation is a guess, and is labelled as one." The rule does not omit such a candidate cause, on the grounds that an experienced hunch is worth stating. Instead it is marked as reasoning rather than evidence. That marking tells the technician it came from none of the five evidence sources: free-text close-out notes, the sensor window, maintenance history, photos and the manufacturer's manual.